Kenji silenced the pull request agent's status updates months ago. On a tricky migration he wants them back, so he posts a comment to unmute, and the updates still don't come.

The cause is an account-wide switch. PR Steward, the agent that works on GitHub pull requests, can be muted on one pull request or on every pull request that you open. The second kind uses the **Mute Steward's progress comments** switch under **PR Steward** in **Settings > Code** on claude.ai. If that switch is on when PR Steward starts on a pull request, it stays muted even after this comment:

```text
@claude steward unmute
```

PR Steward reads your settings when it starts, so turning the switch off applies to later starts. While muted, it keeps working on Kenji's migration, replies in review threads, answers questions, and comments when something needs his attention.